**I set up CMEK on Claude Platform last year and remember having to pick between the key and Legacy ZDR for a workspace. Now I'm administering Claude Enterprise. Do we have to give up Claude Code ZDR to use our key?**

No. On Claude Enterprise, one organization can use customer-managed encryption keys (CMEK) and Claude Code zero data retention (ZDR) together.

The either-or choice you remember is real, but it belongs to Claude Platform, where CMEK and legacy zero data retention (Legacy ZDR) can't share a workspace. CMEK encrypts stored data, and under Legacy ZDR on Claude Platform Anthropic doesn't store prompts or responses. Check which product you're configuring before applying either rule: the pairing works for Claude Code ZDR on Claude Enterprise, and it doesn't for Legacy ZDR in a Claude Platform workspace.